A `FederationIssuer` object in the Claude API represents a federation issuer: a registered external OIDC identity provider. The object records an external IdP that the organization trusts for the RFC 7523 jwt-bearer grant. It is the object returned, for example, by the Archive Federation Issuer endpoint, whose sample response shows an issuer named `github-actions` with the `issuer_url` `https://token.actions.githubusercontent.com`.